Four denies and one allow make up the bucket policy that Terraform writes for an Enterprise Frontier Safeguards (EFS) customer-held S3 bucket. Permanent deletion of slab versions is refused by `NobodyHardDeletesSlabVersions`. Foreign or pathed roles named `anthropic-efs-*` are refused by `OnlyThisStacksAnthropicRoles` and `NoAnthropicRoleUnderAPath`. Any `s3:*` call on the bucket or its objects with `aws:SecureTransport` equal to `false` is refused by `RequireTls`. All four name `*` as the principal. Delivery of inventory reports by the S3 service is the only thing the policy permits, through `S3DeliversInventoryReports`.